A podcast host in Argentina read his Claude invite link aloud to listeners in May 2025. He never filled out a separate entry form, so he wondered what information the prize drawing ran on.

For the Claude 4 Invite Sweepstakes, held from May 22 to June 4, 2025, Anthropic used two things to administer the contest: the entrant's email address and the entrant's referral link information. That use was as set forth in Anthropic's Privacy Policy. Both matched how the promotion worked. Entries came from unique people who signed up for a first-time Claude.ai account through a participant's unique referral link and sent Claude at least one message. Potential winners were then notified by email and had 72 hours from the date the notice was sent to respond with the requested information.